A nonprofit program officer starts a research session, steps away for coffee and wonders whether he will have to come back and ask separately for the write-up. He is using the research agent from Anthropic's claude-agent-sdk-demos repository on GitHub, launched with its `/research` slash command.

According to the command's fifth step, Synthesis, no second request is called for. The instruction to Claude reads: "After all research is complete, automatically spawn report-writer". The report-writer is a subagent, a helper agent with one job, which here is producing the report. Its task under this step is to create a comprehensive synthesis in `files/reports/`. The timing has a condition: the report-writer is to be spawned once all research is complete. The officer should look in `files/reports/` for the result.